Member return types in the Anthropic TypeScript SDK's beta browser toolset (`browser_toolset_20260801`) are given by each member's signature in the base class, `BetaAbstractBrowserToolset20260801`. A string that a member returns is text for the model to read. An action such as a click returns at most one line of it. Reading members are handled differently: the SDK passes along the text from a member like `get_page_text` without cutting it, so the driver is responsible for bounding its length.